The error message names `messages.2`, yet the developer of a warehouse-operations agent still cannot tell which function changed that message. The agent runs on Claude Haiku 5.5, whose preserved thinking ties each `thinking` block to the system prompt, tools and messages before it.

The Claude API reports a break on three surfaces: the `input_transformations` array, the `anthropic-thinking-prefix-mismatch` response header, and the 400 text in `error` mode. None of them identifies the line of application code that made the edit.

Tracing it takes three steps. The header's `pattern` and `changed_validated` fields, which give the shape of the edit and the first changed path, say where in the request to look. That header is unpublished and may be absent, so the developer uses it only when present. A diff of consecutive requests, such as `prefix_diff.py` produces, shows what changed there. A scan of the code then finds what wrote it.